Setting up a fresh laptop, a freelance developer wants the exact order of commands that takes her from a cloned repository to a working, authenticated sandbox manager, plus a way to know it succeeded.

For the containerized NVIDIA OpenShell gateway in Anthropic's openshell-policy quickstart, the order is:

```sh
make dev
make ops-image
make pki
make gateway-up
scripts/ops openshell status
```

`make dev` runs on the machine itself. It creates the `.venv` used by `make apply` and the gRPC client, which the ops container shares. `make ops-image` builds that ops container, where the OpenShell CLI and related tools run. `make pki` produces the gateway's certificates and JWT key, and `make gateway-up` starts the gateway and registers it for the CLI.

The last command, run inside the ops container through `scripts/ops`, is the check. It should report "Connected" and "Authenticated (mTLS transport)".